**Planning to send nudges to learners whose Claude Academy `updated_at` is over a month old. Does that field work as "last active"?**

It doesn't, and you would end up nudging people who are busy studying. A member can go through lessons without `updated_at` changing, unless their status changes along the way.

In an Admin API enrollment, the field holds whichever of these is latest: when Claude Academy recorded the enrollment, when its status or badge last changed, or when the member moved it to your organization. It shouldn't be used to measure activity. The same warning applies under its other spellings: `UpdatedAt` in C# and Go, `updatedAt()` in Java, and `updatedAt` in PHP.